# Code review: web tool settings for a Claude Managed Agents research agent

A pull request proposes this JSON toolset entry for a Claude Managed Agents agent. Creating the agent with it returns a 400 `invalid_request_error`.

```json
{
  "type": "agent_toolset_20260401",
  "configs": [
    {
      "type": "web_search",
      "name": "web_search",
      "enabled": true,
      "blocked_domains": []
    },
    {
      "type": "web_fetch",
      "name": "web_fetch",
      "enabled": true,
      "allowed_domains": ["https://arxiv.org", "*.example.com", "example.com/blog", "wiki.internal", "10.0.0.5"]
    }
  ]
}
```

**`"blocked_domains": []`.** The intent is to block nothing, but Managed Agents refuses empty lists. Delete the field or set it to `null`.

**`https://arxiv.org` and `*.example.com`.** Entries take bare hostnames, without scheme, port or wildcard. Write `arxiv.org` and `example.com`. Capital letters or a single trailing slash would have been harmless.

**`example.com/blog`.** Paths are forbidden in `web_fetch` lists. Only `web_search` accepts a path suffix, provided it has no spaces, `?`, `#` or any of `$ , | ^ !`. Even there a plain hostname is the better choice, because the search provider treats the suffix as a URL pattern.

**`wiki.internal` and `10.0.0.5`.** Remove both. IP addresses are always rejected, as are `localhost` and hosts ending in `.internal`, `.local`, `.localhost`, `.localdomain` or `.invalid`. The same goes for one-label names (`intranet`) and bare suffixes (`com`, `co.uk`). A non-ASCII name needs its `xn--` Punycode form.

The corrected entry:

```json
{
  "type": "agent_toolset_20260401",
  "configs": [
    { "type": "web_search", "name": "web_search", "enabled": true },
    {
      "type": "web_fetch",
      "name": "web_fetch",
      "enabled": true,
      "allowed_domains": ["arxiv.org", "example.com"]
    }
  ]
}
```

Correct syntax does not guarantee acceptance. The create or update call can still fail for provider-dependent reasons: a domain that Anthropic's crawler may not access or, if `user_location` is added to `web_search`, an unsupported `country` or an invalid IANA `timezone`.